An architect assessing a two-assistant design asks what happens if the draft handed to the checking assistant contains malicious instructions, and how a checker with no tools can answer at all. The road trip planner quickstart for Claude Managed Agents gives its Plan reviewer (`claude-opus-5`, defined in `agents/plan-reviewer.md`) a deny-by-default toolset:

```yaml
tools:
  - type: agent_toolset_20260401
    default_config:
      enabled: false
```

The README gives two reasons. The setting is a security boundary, because a poisoned draft has no tool to reach. It also keeps the review fast, since the reviewer judges the draft text alone. The critique still routes back to the planner, because agent-to-agent messaging is platform machinery and not a tool, so disabling the toolset does not cut it off.